Legal tests differ from one circuit to another and shift over time, which means the controlling authority named in a triage needs confirmation that it is current. The checking duty extends to five kinds of cited material: cases, statutes, registration numbers, claim quotes and exhibits, each to be compared with its authoritative source before reliance. This requirement is written into the closing section of the memo template used by `/ip-legal:infringement-triage`, a skill in Anthropic's claude-for-legal repository.